**Q: What do I need installed before trying the openshell-policy demo?**

The demo in the `openshell-policy` quickstart (anthropics/claude-quickstarts) runs the Discover, or staging, phase on one laptop. Run the sibling `../openshell/` quickstart first: it installs OpenShell 0.1.2, checks Docker, `jq` and the `ant` CLI, and shows one sandbox per session working. You also need Python 3.11 or later. The OpenShell gateway can run in two ways. The demo's main steps use the gateway that `../openshell` installs, and the alternative runs it in Docker for machines where OpenShell's binaries cannot run. The README notes that the whole demo has run end to end only the second way, with the gateway in Docker.